An `aud` claim of the form `api://<guid>` is what a Claude for Office bootstrap endpoint (the handler an admin runs for per-user config) should expect when it receives an access token in place of an ID token. That value is the API's Application ID URI, and the client GUID is not the right comparison. The handler also confirms that `scp` includes the scope(s) the admin defined, separated by spaces if there are several, while signature, `iss`, `exp` and `oid` are handled as for an ID token. The manifest setting that triggers this is `entra_scope`.